**Only our finance lead will ask Claude about invoices. If I attach a Claude Tag Bundle with the invoicing credential to a big shared Slack channel, it stays her credential, right?**

No. Access follows the attachment, not the person you had in mind. Anyone who can work with Claude where the Bundle is attached can have Claude use the Bundle's credentials, and in a large shared channel that can be many people besides your finance lead.

So give the secret only the access that Claude needs. If Claude only has to look invoices up, store a key that can do no more than that at the invoicing service. The warning applies to any credential that you add with the Claude Tag API (beta, Claude Enterprise organizations only).